# Symptom and Fix: Memory Store Setup Calls That Fail

These entries cover memory stores (public beta) in Claude Managed Agents, using the Python SDK. A store (`memstore_...`) holds memories (`mem_...`), each a text file addressed by `path`.

## The deploy script returns `409` on its second run

```python
client.beta.memory_stores.memories.create(
    store.id,
    path="/glossary.md",
    content="SKU: stock-keeping unit. RMA: return authorization.",
)
```

**Cause:** this call seeds the store, an optional step that loads reference material before any session runs. It creates and never overwrites. The first run filled `/glossary.md`, so the second gets `memory_path_conflict_error`.

**Fix:** the error carries `conflicting_memory_id`, the ID of the memory holding that path. To replace the text, update by ID:

```python
client.beta.memory_stores.memories.update(
    memory_id,  # the conflicting_memory_id value
    memory_store_id=store.id,
    content="SKU: stock-keeping unit. RMA: return merchandise authorization.",
)
```

Note the argument order: `create` takes the store ID first, while `update` takes the memory ID first.

## A running session won't take the store

**Cause:** `sessions.resources.add()` does not accept the `memory_store` type, so an existing session cannot gain a store.

**Fix:** create a new session with the store in `resources[]`.

## The resource entry is incomplete

**Cause:** two fields are required, `type` and `memory_store_id`.

**Fix:** the smallest valid entry is:

```python
{"type": "memory_store", "memory_store_id": store.id}
```

## A mixed `resources[]` list doesn't carry over to a self-hosted environment

**Cause:** memory stores normally share the array with `file` and `github_repository` resources, but self-hosted environments accept `memory_store` and nothing else.

**Fix:** remove the other resource types from sessions on that environment.

## A memory store request returns `400` after adding a header

**Cause:** the SDK already sets `agent-memory-2026-07-22` on `client.beta.memory_stores.*` calls, and sending `managed-agents-2026-04-01` alongside it is rejected.

**Fix:** drop the extra header from those calls.